An IT help-desk bot has a home-made rule: when a ticket escalates, the code raises the model's effort level for the next message. The bot runs with thinking off, and the Claude API rejects escalated turns with a 400 error containing "effort cannot change when thinking is disabled on this model."

The rule makes a per-message effort change, which sets a different `output_config.effort` level partway through a conversation. The error covers both ways of turning thinking off, `"disabled"` and `"between_tools"`.

The developer has two options. One is to delete the change, so the conversation stays at the level already in effect, which the error message names. The other suits a bot that needs its escalation rule: switch to adaptive thinking by leaving out the `thinking` parameter or by sending this field:

```json
{"thinking": {"type": "adaptive"}}
```